A developer at a public affairs agency, Tomasz, has been asked to give the team's AI tools and workflows access to data about what the press and social networks are saying. He needs to know what component does the linking and what the agency has to have in place beforehand.

The component is the Meltwater MCP server, the server behind the Meltwater plugin on the Claude marketplace. Its listing states the role in one sentence: "The Meltwater MCP server connects AI tools and workflows to Meltwater’s media and social intelligence." The AI tools sit on one side, Meltwater's intelligence sits on the other, and the server joins them.

The prerequisite is commercial. Using the Meltwater MCP server requires an active Meltwater subscription, so Tomasz confirms with the agency's finance contact that theirs is active before he plans any work around it.